**One consult at the start and one at the end**

An agent that asks for a plan before it begins and for a review before it finishes makes two advisor calls. That total is below the level at which Anthropic recommends caching for the advisor tool (`advisor_20260301`, beta in the Claude Messages API). A longer job that also consults when stuck or when changing approach may reach three calls or more, and only conversations expected to do so should enable the tool's `caching` option.